Environment constraints and lifecycle constraints are two things that Claude is told to bring up early when it helps someone design a Zoom meeting bot. The instruction comes from the partner-built Zoom plugin in Anthropic's `anthropics/knowledge-work-plugins` GitHub repository. It is the fourth and final step in the workflow of that plugin's `/build-zoom-bot` skill, which handles meeting bots, recorders, and real-time media workflows.